A travel-booking server built on the Model Context Protocol (MCP) asks two questions during one long job: the seat preference and the hotel choice. Kofi, its developer, marks the job as running again after the first reply, so the client stops showing that the traveller still owes an answer.

SEP-1686 (Tasks, created 2025-10-20) says when such a job may resume. A task is the durable state of a request, and `input_required` means that it is waiting on the requestor, the side that sent the request. With multiple related requests pending, the task should remain in `input_required` until all are resolved. Once the receiver, Kofi's server, has all required responses, the task may leave that status, typically back to `working`.

SEP-1686 is a historical record of the experimental feature in the `2025-11-25` specification; the draft specification carries tasks in the `io.modelcontextprotocol/tasks` extension (SEP-2663).